After changing a token in her cluster, Mei noticed that the pod kept serving the old one. Her manifest mounted a single file out of the Kubernetes Secret with `subPath`, a habit from other workloads at the game studio where she works.

For the self-hosted Agent Proxy for Claude Code, that mount style is the problem, because a `subPath` mount doesn't update. When the proxy runs in Kubernetes, the values named in its secrets file as `file:` or `env:` come from Secrets:

* A `file:` value comes from a Secret mounted read-only as a whole volume.
* An `env:` value comes from `secretKeyRef`.

Mei drops `subPath` and mounts the entire Secret read-only. If the token originates in another secret manager, she keeps the Secret current with her own sync, which takes the place of the root script for other secret managers.